After a reorganization, a customer of a cloud-configuration review tool wants its account tied to a different Anthropic organization than before. The tool's developer sends a new enrollment link, and the Verification Portal answers **This partner profile is already linked to a different organization**.

On Claude Platform, a user profile, the record that identifies one end customer's traffic, links to only one organization. When it is already linked to a different one, the portal shows that message and doesn't link it, so sending more links changes nothing. The old connection has to be removed first. An admin or owner of the organization the profile is currently linked to can unlink it under **Linked accounts** in the portal. After that, the developer creates a new link and sends it to an admin or owner of the intended organization.